The `evaluated_permission` field shows which tool calls the server denied or paused in Claude Managed Agents (beta). It appears on three event types:

```text
agent.tool_use
agent.mcp_tool_use
agent.custom_tool_use
```

Java and PHP spell the field `evaluatedPermission`, while C# and Go spell it `EvaluatedPermission`. In a multiagent session, also list each thread's events so that the check covers them.